Employee laptops at Viktor's company block the `ssh` command. One manager asks him to let developers download anything from remote servers through Claude Desktop on 3P, and another asks him to make server files unreachable by shutting downloads off.

Both requests concern `remoteFileDownloads`, the key that governs file downloads from an SSH host or WSL in Code, and both rest on a misunderstanding of its values. Setting `all` can let users take files off a host in bulk even where devices block `ssh`, and the app keeps no log of it. Setting `none` is not a security boundary, because users can still open files.

Viktor explains both points and chooses the third value, `limited`. He sets it explicitly, since with no admin policy an unset key means `all`.